# Field Reference: What Each Key in a Workflow Run Event Holds

Claude Managed Agents (beta) describes a dynamic workflow run, a multi-thread job started by a session's agent, through events whose names begin with `workflow_run.`. This reference goes key by key.

**`workflow_run_id`** identifies the run and starts with `wrun_`. It first arrives on `workflow_run.created`. All three status events carry it: `workflow_run.status_running` (the run is executing), `workflow_run.status_idle` (it was paused) and `workflow_run.status_ended` (it is over, with a `result` added).

**`name`** and **`description`** come on `workflow_run.created`. The model writes the name, or the server assigns one. The description is `null` if the workflow supplies none.

**`workflow_run_phase_id`** appears, next to `workflow_run_id`, on both `workflow_run.phase_started` and `workflow_run.phase_ended`.

**`phase_started_id`** is the additional key on `workflow_run.phase_ended`. It ties the end of a phase to its start, and is the value to match on instead of position in the stream.

**`result`** belongs to `workflow_run.status_ended`, always the last status event of a run. It is a union on `type`:

```json
{"type": "completed"}
{"type": "error", "error": {"type": "...", "message": "..."}}
{"type": "stopped"}
```

The middle form is the only one with an `error` object. More `type` values may be added, so handle an unknown one as a run that ended some other way.

**`error`** occurs in two positions: at the top level of `workflow_run.error`, and nested as `result.error` inside an ended event whose result is an error. Both have a `type` and a `message`, so one parsing function covers them. The ended event has no top-level `error` key.